**Fixed Frame and Variable Art: A Comparison**

The algorithmic-art skill in Anthropic's anthropics/skills repository has Claude build generative p5.js art inside a viewer template, `templates/viewer.html`. The template's parts fall into two groups that are treated in opposite ways.

| | Fixed sections | Variable sections |
|---|---|---|
| Contents | Header, sidebar structure, Anthropic colors and fonts, seed controls, action buttons | Algorithm, parameters, UI controls for parameters |
| Treatment | Kept exactly as shown | Replaced, where the file's comments mark them |

On the fixed side the rules are specific. The Anthropic branding stays, with its Poppins/Lora fonts, light colors and gradient backdrop, and the sidebar keeps the sequence Seed, Parameters, Colors (optional) and Actions. Claude is told not to create the HTML from scratch, invent custom styling or color schemes, use system fonts or dark themes, or alter the sidebar structure.

The variable side answers to the algorithmic philosophy, the manifesto that Claude writes before coding. That philosophy's principles call for living algorithms rather than static images with randomness (pure generative art), for beauty that emerges from execution so that each run is unique (process over product), and for ideas conveyed by mathematical relationships, forces and behaviors instead of static composition (parametric expression).

What replaces the template's algorithm therefore differs by theme. A philosophy of organic emergence might use feedback loops and interactions, random processes constrained by natural rules, or elements that accumulate or grow over time. One concerned with mathematical beauty might draw on trigonometric functions and harmonics, geometric relationships and ratios, or precise calculations that yield unexpected patterns.